Nested skill loading in Claude Code concerns skills kept in `.claude/skills` folders below the folder where the session started. Version 2.1.319 restricted it when the Bash sandbox is on: those skills load only if the user starts Claude Code in that lower folder or moves there with the `/cd` command. The restriction is stated for sessions with the Bash sandbox turned on.